Settings, skills, agents, commands and hooks under `.claude` are protected from sandboxed writes in two places since Claude Code 2.1.325: the launch folder, as before, and now added directories as well. Git operations can run into protected files. If an autostash pull, a `git stash` or a `git checkout` running in the sandbox is unable to update them, Claude now receives a note about it. The write refusals come from Claude Code's sandbox.